Each Monday, an event planner asks Claude in a chat to summarize his Gmail inbox. When he opens the overview of his month with Claude, it mentions a venue booking that came up in those emails, and he wonders whether the emails were read into it.

Claude's monthly recap doesn't incorporate the raw email or file when Claude pulls content from a connected service such as Gmail or Google Drive into a chat. It may, however, incorporate anything Claude wrote in the chat about that content. In his case, the emails themselves aren't pulled into the recap, but the inbox summary Claude wrote is, so a booking described in that summary can surface.

The recap is available with memory on for Free, Pro, Max, and Ultra plans, and not for Team or Enterprise plans.